The STS action `sts:GetWebIdentityToken` explains why Claude Platform on AWS lists outbound web identity federation as a prerequisite. The service's gateway invokes this action server-side to mint a JWT, and it forwards that token to Anthropic. AWS accounts have the capability disabled by default, without exception, so it has to be enabled once for each account before API calls can succeed.